**Millennium has its own AI lab. What does it do with Claude there?**

According to Anthropic's August 2026 article, Millennium uses its internal AI lab to pressure test Anthropic's latest Claude models against ambitious use cases. Anthropic frames this as Millennium continuing to push the frontier and putting Claude to work on innovation in a fast-paced environment. The same lab is where the investment firm's risk experts were building a Claude-powered digital risk analyst, with Anthropic's research and applied AI teams working beside them.